Four to six substantial paragraphs is the length required of a real algorithmic philosophy, the written movement that Claude creates ahead of p5.js generative art, so the samples that illustrate one are marked as condensed. There are five such samples: "Stochastic Crystallization", "Field Dynamics", "Recursive Whispers", "Quantum Harmonics" and "Organic Turbulence". All of them are found in the algorithmic-art skill, which Anthropic publishes in its anthropics/skills GitHub repository.